**Retrieval-augmented generation (RAG) with Claude**

Retrieval-augmented generation, or RAG, is the practice of retrieving only the documents that match a user's question and having Claude answer from them. Consider an online store whose help center holds thousands of articles. When a customer asks "How do I return an order?", the store's app searches the help center for articles about returns and sends Claude just the few it found, along with the question. RAG avoids including every article with every question, which would make each request to Claude slow and expensive.